For fencing, provenance and caps, identity, gate state, memory writes and adversarial cases in a shopping or merchant agent, the rules are collected in the skill `commerce-trust-safety`. Questions about adding a component, the event stream, server-side enrichment or presentation tools go to a different skill, `commerce-ui-tools`. The two belong to commerce-builder, the Claude Code plugin in Anthropic's anthropics/commerce-agents repository.